**Q: `s3_access_denied_error` in a Managed Agents session on Bedrock. Causes?**

There are two. Either S3 refused the execution role that the sandbox uses, or the bucket is owned by an account other than the one that created the session. In the beta Claude Managed Agents API on Amazon Bedrock, this error arrives as the `error` object of a `session.error` event, and the sandbox runs no tools until it starts successfully.

To see which entry failed, read the error's `path` field. It holds that entry's `mount_path`, or null when the entry could not be identified, so your code should accept a null value. The `message` field gives a human-readable description.